# How to make a first sign-out call with the Claude Enterprise Admin API in Python

The sign-out endpoint, in beta for Claude Enterprise, ends a member's Claude sessions on every browser and device without removing them from the organization.

**1. Get a suitable key.** It needs the `write:members` scope, and without it the answer is 403. It also has to be bound to one organization. An unbound key created for a parent organization is rejected with 401, exactly as a missing, invalid, or deleted key is.

**2. Choose a target who agrees to be signed out.** An administrator is a valid test subject. The key can sign out owners, `membership_admin` members, and members whose custom roles include the permission to manage owners. The primary owner is the exception. Owners and the primary owner have the same reach through **Sign out everywhere** on the Members page.

**3. Send the request.** It has no body, and the Python SDK adds the beta header for you:

```python
import anthropic

client = anthropic.Anthropic()

user = client.beta.organization.users.sign_out("user_01AbCdEfGhIjKlMnOpQrSt")
print(f"id: {user.id}")
```

If your SDK version lacks the method, send `POST /v1/organizations/users/{user_id}/sign_out` over HTTP with `anthropic-beta: admin-user-sign-out-2026-10-08`.

**4. If you get 400, find out which one.** Error bodies follow the standard Claude API shape: `type: "error"`, `error.type`, `error.message`, `request_id`, and the specific code in `error.details.error_code`. There are four causes:

- `cannot_sign_out_primary_owner` means you targeted the primary owner, and `error.type` is `invalid_request_error`.
- `organization_not_enrolled_in_beta` means the endpoint isn't available to your organization.
- The `anthropic-beta` value was left out, and the message names it.
- The path `id` doesn't begin with `user_`, as happens when an email address is passed.

A `user_` ID that belongs to no member of your organization produces 404, not 400.